Under rootless Docker, containers in an Anthropic MCP tunnel stack have no path into the host network namespace, so an MCP server started as a host process is out of reach. Moving that server into the Compose file as its own service resolves the problem, according to the mcp-tunnels plugin. The sign of this situation is a `dial tcp ...: connect: connection refused` error for `host.docker.internal`.